**Creating, reading and editing a service account from Go**

Three operations on a single organization service account each produce an `*anthropic.ServiceAccount` in the Anthropic Go SDK. Creation is a POST to /v1/organizations/service_accounts, made by `client.Organization.ServiceAccounts.New`. Retrieval is a GET to /v1/organizations/service_accounts/{service_account_id}, made by `client.Organization.ServiceAccounts.Get`. An edit is a POST to that ID-specific path, made by `client.Organization.ServiceAccounts.Update`.

```go
// newBody is an anthropic.OrganizationServiceAccountNewParams
created, err := client.Organization.ServiceAccounts.New(ctx, newBody)

account, err := client.Organization.ServiceAccounts.Get(ctx, serviceAccountID)

// updateBody is an anthropic.OrganizationServiceAccountUpdateParams
updated, err := client.Organization.ServiceAccounts.Update(ctx, serviceAccountID, updateBody)
```